`Enabled = true` on a `CitationsConfigParam` makes one document citable in the Claude API C# SDK. The setting belongs to the individual content block, so every `DocumentBlockParam` that Claude should be able to cite carries its own copy. A `SearchResultBlockParam` can set the same option in the shorter target-typed form, where the compiler infers the type from the property.

```csharp
// On a DocumentBlockParam:
Citations = new CitationsConfigParam { Enabled = true },

// On a SearchResultBlockParam:
Citations = new() { Enabled = true },
```